Getting Okta to accept a service app's token request for Claude API Workload Identity Federation depends on the scope, since Okta refuses `client_credentials` requests lacking a granted one. Two items on the custom authorization server address this. One is a scope available to the app, such as `anthropic.access`. The other holds at least one rule that allows this service app to ask for that scope, and Okta calls it an access policy.